Before adding a new integration to his team's setup, an operations lead named Devon likes to see every action it exposes. The one he is reviewing lets an agent pay for a human's answer, and he wants the complete inventory.

The Countersignatory plugin in the Claude marketplace provides five tools:

- `countersignatory_quote` prices a task, free and read-only.
- `countersignatory_register_interest` records demand for markets that are not yet live.
- `countersignatory_spot_index` shows the going rate for every market.
- `countersignatory_place_order` creates an unpaid order and returns ways to pay.
- `countersignatory_get_order` returns an order's status and its answer.

With those five, Devon's agent can look up prices, order a human judgment, collect the result and signal interest in products that cannot yet be bought.